Working out which organization owns a chat listed by the Claude Compliance API can be done with either of two fields, and only one of them is current. The organization's UUID, such as `abcdef01-2345-6789-abcd-ef0123456789`, is returned in `organization_uuid`. The other identifier, in a form like `org_abc123`, comes in `organization_id`, which `GET /v1/compliance/apps/chats` still includes but marks as deprecated.